**Where to get help with Slack MCP integration**

A user who hits an integration problem or has a question about Slack's MCP server has two places to turn. One is their workspace administrator, and the other is Slack's official documentation for the server, published at https://docs.slack.dev/ai/mcp-server/. Both routes are the ones named in the README for the Slack plugin, a partner-built listing in Anthropic's knowledge-work-plugins repository.